**Why a sandboxed command can edit `~/.claude.json`**

A command that Claude runs in a Claude Desktop on 3P Code session on macOS may be able to rewrite `~/.claude.json` or the contents of `~/.claude`, alter other programs' files in the user's temporary folder, and read the gateway certificate files, even though the organization's launcher confines the session. Claude Code itself needs access to those locations, and whatever the corporate launcher's `sandbox-exec` profile allows Claude Code, it also allows the commands that Claude runs.